A doubling of adoption within a single month, together with user engagement rising 40-50% each week, was the growth Block reported for an internal AI tool, with the weekly rise coming as staff found new ways to use it. The tool was codename goose, Block's open source agent running on Claude through the Databricks Data Intelligence Platform, and the figures appear in Anthropic's case study of Block.